# Logbook: a four-day freeze on a daily digest agent

These entries follow a scheduled deployment in Claude Managed Agents (beta) through an office closure. A scheduled deployment starts agent sessions on a cron schedule, and this one uses `"0 20 * * *"`, so it fires at 8:00 PM every day. The calls use the Python SDK.

**Thursday, 8:05 PM.** Tonight's session started five minutes ago. The operator pauses the deployment anyway:

```python
client.beta.deployments.pause(deployment.id)
```

The digest session carries on with its work. A pause holds back scheduled triggers from that moment forward and leaves alone any session that an earlier deployment run started. The deployment's `paused_reason` field now reads `{"type": "manual"}`.

**Friday, 8:00 PM.** Nothing fires.

**Saturday, 11:00 AM.** A manager asks for one digest despite the freeze. Unpausing isn't necessary, since the `run` endpoint accepts manual runs on a paused deployment:

```python
run = client.beta.deployments.run(deployment.id)
```

A session is created immediately. The deployment run, which is the record of the attempt, has `trigger_context.type` set to `"manual"`, so it can be told apart from the `"schedule"` runs. The team used this same call to test the deployment before committing to its cron schedule.

**Saturday and Sunday, 8:00 PM.** Two more scheduled triggers are suppressed.

**Monday, 9:00 AM.** The office reopens:

```python
client.beta.deployments.unpause(deployment.id)
```

`paused_reason` is cleared. No catch-up sessions appear for Friday, Saturday or Sunday, because triggers missed during a pause are never backfilled. The schedule resumes with the next scheduled occurrence, Monday at 8:00 PM.

One note for whoever reads `paused_reason` later: `{"type": "manual"}` means a pause call was made. When the platform pauses a deployment after a failed run, `paused_reason.error.type` carries that run's `error.type` instead.